Someone on a team building a Claude event-ticketing helper offers a shortcut: drop a `build-report.mjs` into the repo so that everyone gets the richer eval report. The Claude API skill's eval workflow forbids this. The full builder is picked only if `shared/evals/report/build-report.mjs` exists next to `build-report-lite.mjs` in the extracted skill directory; otherwise the lite builder runs. The project is never searched for the file, no copy is placed there to run from, and a file of that name found elsewhere is not executed.

The reason is trust. A report builder executes unattended every round under the user's standing approval. The skill directory sits outside the project, where a write still goes through a permission prompt, whereas a file can land silently in the working directory.